**Troubleshooting Claude in Chrome: Logins, Approvals and Access**

Claude in Chrome lets Claude read and act on websites in your Chrome browser. These entries cover three situations that come up when a task involves a protected site.

**The site needs a login and Claude hasn't got past it.**
Claude can't sign in to a tool for you. Log in yourself, once, in your browser. From then on Claude works inside that authenticated session. With the session in place, web apps behind a login become scriptable, as does anything else with a browser interface, including tools that your team built. You can then ask, for example: "Open the procurement system, find every PO from our top ten suppliers in Q3, and pull the line items into a spreadsheet."

**Claude asks for approval in the middle of a task.**
This is the default behavior. Claude in Chrome checks with you before a sensitive action, and each request can be approved or denied separately. Read what Claude proposes to do, then decide.

**You aren't sure how much Claude can see.**
Claude sees what you see. The same principle holds for connectors, the direct links between Claude and particular tools. On the open web, however, "what you see" extends to anything you have access to. Choose deliberately what you open up to Claude. When a site is sensitive, narrow what Claude can act on there, and review each proposed action before you approve it.